The Legal Brain Agent MCP server, which gives Claude direct access to a Japanese legal database, was developed by Bengo4.com. In the plugin's listing on the Claude marketplace, Bengo4.com is called "Japan's leading legal platform." That phrase is the listing's characterization of the developer. The server provides an AI agent specialized in legal work, intended for lawyers and corporate legal professionals.